**Reply to a colleague: "Do I check the webhook myself before parsing it?"**

Hi Tomasz,

You asked how your Rust endpoint should treat incoming Claude Managed Agents webhooks, and whether to deserialize the payload before or after checking it. Anthropic's Rust SDK has a beta method that does the checking and the parsing in one step, so the order is decided for you.

```rust
// body: the raw request body; headers: the headers of the same request
let event = client.beta().webhooks().verify(&body, &headers)?;
```

Your draft had the web framework turn the payload into a struct and then handed that struct onward. Change the handler so that it keeps the body in raw form, because that is what `verify` expects. The parsed event comes out of the call as `event`, and you work with it from there.

You also planned to write a separate timestamp check. `verify` already covers it: the method examines the delivery's signature and its timestamp, and you get the event back when both pass. Otherwise the `?` takes the error path and the rest of your handler does not run.

Notice that the secret is absent from the argument list. Set the environment variable `ANTHROPIC_WEBHOOK_SIGNING_KEY` to your webhook signing secret and create `client` with `Client::from_env()`, which reads it from there.

One limit matters if the endpoint later moves to a cloud platform's client. The Managed Agents methods under `client.beta()` exist on `platforms::aws` and `platforms::google_cloud`, and on none of the other cloud platform clients. You don't have to add the beta header, as the methods attach it themselves.